**I'm fairly new to Zoom's Video SDK on React Native and assumed the wrapper's helpers only cover audio and video, with chat and recording handled somewhere else. Have I got that right?**

No, the helper set is much wider. In the partner-built Zoom plugin for Claude, kept in Anthropic's knowledge-work-plugins repository, the Video SDK React Native guide lists these helper modules: session, user, audio, video, share, chat, recording, transcription, phone, CRC, annotation and subsession. Chat and recording are both on that list, next to audio and video. A helper here is an object that the wrapper exposes through `useZoom()` or the handler. The guide introduces the list with "include", so read those twelve as the ones it names.